While reviewing a teammate's setup, a network administrator sees the tunnel's domain written into the proxy's settings file and asks whether that line can be dropped. It cannot.

The Docker quickstart run by `/create-docker-mcp-tunnel` (mcp-tunnels plugin) writes `config/mcp-proxy.yaml` for Anthropic's mcp-proxy, the container that routes MCP tunnel traffic by hostname:

```yaml
listen_addr: ":8080"
log_level: info
tunnel_domain: <TUNNEL_DOMAIN>
tls:
  cert_file: /data/tls.crt
  key_file: /data/tls.key
routes:
  echo: http://hello-mcp:9000
```

The file sets the listening address to `:8080`, the log level to `info`, the TLS certificate and key paths under `/data`, and the routes. The `tunnel_domain` key is required because the proxy strips it from the incoming hostname to find the subdomain, which it then looks up in `routes`. The placeholder is replaced with the real domain shown on the tunnel detail page in the Claude Console.